Rubrics in Claude Managed Agents, marked beta in Delba de Oliveira's July 22, 2026 article on verification loops, let users verify outcomes against a rubric. Claude Managed Agents is a managed agentic service, and the verification is done by a separate grader agent. Failures loop back for rework automatically. The article listed rubrics among the built-in ways for Claude's work to be checked.